**I've been reading about the `/quick-fix` example in Anthropic's plugin-dev plugin. I assume it encourages Claude to refactor the surrounding code while it's in there?**

No, it asks for restraint. The `/quick-fix` example in the plugin-dev command-development skill instructs Claude to aim for a simple, direct solution, keep changes minimal, follow existing patterns and introduce no breaking changes. The body of `.claude/commands/quick-fix.md` lays out a four-step approach:

```markdown
**Approach:**
1. Identify the issue
2. Find relevant code
3. Propose fix
4. Explain solution
```

The command ends by telling Claude to "Provide code changes with file paths and line numbers." Like the other examples in that skill, these lines are instructions for Claude to follow rather than messages to the user.